**`setup.sh` in the Claude apps gateway AWS example**

`setup.sh` is a file in the `examples/gateway/aws` directory of the anthropics/claude-code repository. It scripts the walkthrough for deploying Claude apps gateway on AWS from end to end, and it does so through the `aws` CLI, the command-line interface for AWS. The walkthrough that it follows is published at https://code.claude.com/docs/en/claude-apps-gateway-on-aws. Like the other files in the directory, the script is a working example rather than a supported production deployment.